An S3 bucket that holds a Claude workspace's Sealed Safety Data has ACLs disabled through `BucketOwnerEnforced`, blocks public access, and leaves S3 Object Lock off. It has versioning enabled and encrypts by default with its KMS key, which is referenced by key ARN and paired with S3 Bucket Key turned on. This configuration is what the CloudFormation or Terraform setup file produces for customer-owned storage, a feature of Enterprise Frontier Safeguards (beta).